**Q: If my Claude Code mod's call gets refused after the user hits Esc, Claude Code queues it and runs it later, right?**

It doesn't. Nothing queues or repeats a refused or dropped call on a mod's behalf, and calls stay refused until the user's next input. Your mod has to make the call again itself, and the place to do that is a `turn.complete` hook.

Don't expect the first `turn.complete` to succeed, though. The event can fire before the user has sent any input: for the interrupted turn itself, and for a subagent's turn. A retry made at that point is refused again. Write the retry so that a second refusal saves the arguments once more, leaving them for a later `turn.complete` hook run.